**Troubleshooting the Browser Toolset Quickstart**

These symptoms apply to the example driver of the Browser Toolset Quickstart (anthropics/claude-quickstarts), the code that runs Claude's browser tool calls in one Chromium tab.

**Chromium cannot open its profile on Ubuntu.** The snap-packaged Chromium is unable to open a profile under `/tmp`. Install Google Chrome's `.deb`, or set `CHROME_PATH` to a build that is not a snap. Besides `CHROME_PATH`, which names a specific binary, the quickstart can use `google-chrome` or `chromium` from the `PATH`.

**Every call fails after 60 seconds.** The driver does not handle a page that has stopped answering, and a page showing an alert, confirm or prompt dialog counts as one. All subsequent calls fail this way, `navigate` among them.

**`navigate` gives up after 30 seconds.** This happens when a page replaces itself by script before its document is parsed, leaving `navigate` waiting for a document that never arrives.

**A read fails once or shows the previous page.** A click or a page script may have started a navigation. The model reads again or waits.

**The browser reached a host the URL policy would refuse.** The policy checks only the address requested by the model, and the driver has no request interception. Redirects, and images or scripts on allowed pages, can still get through. Block them with egress rules.

**Nothing is visible.** Set `HEADLESS` to `0` to watch. Two tabs appearing is normal: one is Chromium's own blank start-up tab, the other is the driver's working tab.

**A different model is wanted.** The `MODEL` environment variable chooses which model runs.